An effort setting, the level that decides how many tokens Claude spends, should be retested after a model upgrade. Claude Sonnet 5.6 is calibrated differently from Claude Sonnet 5.5. Claude Opus 5.5 calls for trying several levels on your own tasks, and Claude Opus 5 for a fresh effort sweep on your evals. Defaults shift too. With effort omitted, Claude Sonnet 5.6 runs one level below earlier Sonnet models that support effort, and Claude Opus 5.5 runs one level below Claude Opus 5 and earlier Opus models.